# Design note: access boundaries for Claude Desktop SSH sessions on a shared Linux host

**Scope.** Several engineers will use Claude Desktop's SSH sessions, which run Claude Code on a remote machine, against one Linux host. They sign in to Desktop with Claude accounts.

**Privileges.** For every user that Desktop logs in as, it installs by default Claude Code and a helper program called `server` in `~/.claude/remote/`. No `sudo` is needed to install or start them, and both run as the login user. We will review each login user's rights on the host, `sudo` rules included.

**Network exposure.** The helper opens no listening network port. Desktop talks to it through the user's SSH connection, over a Unix socket named `rpc.sock` under `~/.claude/remote/run/`. The socket's mode is 600 and its folder's mode is 700, so no other user on the host except root can connect. Claude Code and the programs that it starts can still listen on ports.

**Sign-in.** Desktop signs Claude Code in on the host for the person who uses Desktop. That holds unless the organization runs Desktop on a third-party provider, which ours doesn't.

**Unattended processes.** On Linux, an administrator can limit how long Desktop's remote processes run with no connection. The guide for that limit is written for third-party providers, but the limit works with a Claude account too.

**Decommissioning.** Dropping the host from the `sshHostAllowlist` managed settings key is not a guaranteed stop. Desktop v3.6556.0 or later attempts to end the user's sessions there only if it is still connected when it reads the updated list, and that read can take half an hour or more. We will end leftover processes on the host ourselves.